**Q: A runner grabs my Claude Code session and it fails almost instantly. I'm fairly new to running these in our network. Where can I see what actually went wrong?**

Open the session in claude.ai/code, where the error is shown. If it says that git couldn't authenticate, check the git credentials of the runner, the process on your infrastructure that picked up the session. On a runner started with `--use-anthropic-git-proxy`, look in the runner's log for `access denied by the git proxy`, or for a git error naming an `api.anthropic.com` address that contains `/git_proxy/`.

On v2.1.225 and later, an unwritable base directory stops the runner at startup instead of failing sessions. Claude Code self-hosted environments are in public beta on Team and Enterprise plans.